Strong writing in both code and prose is a quality that one marketing executive says the Claude models, as a family, have always had. He tied it to his own field with the remark, "One of the things we love about Claude is that it has really good taste, and marketing's all about taste." The speaker was Kipp Bodnar, HubSpot's Chief Marketing Officer, quoted in the case study on HubSpot's use of Claude.